**When two groups give a plugin different levels in Claude Desktop 3P**

If one group marks a plugin **Not available** and another marks it **Required**, a user in both gets **Required**. The order of precedence is **Required**, **Added by default**, **Available**, **Not available**. These levels come from the **Installation by plugin** tables in Enterprise Admin Console permission policies, which call for Claude Desktop 20.3155.0 or later on all devices. A policy shows a table per organization-wide marketplace that it doesn't list itself, under **Plugin marketplaces**, and only with **Also include the organization’s marketplaces** selected.